**Better results for about the same tokens**

Roughly equal token counts, better output: that is what Anthropic found in its own testing when it gave two Opus versions the same task, each at its default effort setting (the control for how much work Claude does per request). The older model was Claude Opus 4.7, and the one that did better was Claude Opus 4.8. Lydia Hallie shared the result on July 7, 2026, after the Opus 4.8 launch, as practical guidance for Claude Code users picking an effort level.